**Q: Two bundles on the same Slack workspace in Claude Tag, each with a credential for the same host. Where's the setting to rank one above the other?**

No such setting exists. Claude Tag ranks credentials across scopes, the three levels where a bundle can apply: channel beats workspace, which beats **Slack**. Within a single scope, such as your workspace, the order among overlapping credentials isn't admin-configurable. Avoid binding overlapping credentials for a host at the same scope, because you can't predict which key acts, and a security review can't either. The narrowest-scope rule gives a predictable order only when the credentials sit at different scopes.